A chat assistant on Claude Fable 5.2 that seldom flags errors in its previous replies may be following text carried over from a Claude Opus 5.5 prompt. In Anthropic's tests at `high` effort, Claude Fable 5.2 thought less about follow-up questions and was far less likely to mention its earlier mistakes when told to consider a prior answer settled and focus on the latest message. Those two sentences are known as the "treat that answer as done" lines.